# Choosing a worker and a host for self-hosted Managed Agents

A `self_hosted` environment in Claude Managed Agents needs a worker to serve it, and the prebuilt choices are the `ant` CLI worker and the SDK helpers. The feature is in beta (header `managed-agents-2026-04-01`) on both the Claude API and Claude Platform on AWS. Three questions narrow the options.

**Which operating system will the host run?** Linux and macOS qualify. Whichever worker you select, `/bin/bash` must be present at that exact path, since the worker's `bash` tool executes it without looking at `PATH`. An image that keeps Bash elsewhere does not meet the requirement. Mac hosts get the system Bash 3.2.

**What else can you install?** The SDK languages differ:

| SDK worker | Extra needs |
| --- | --- |
| TypeScript | `unzip` and `tar` on the `PATH`, plus Node.js 22 or later |
| Python | No additional binaries |
| Go | No additional binaries |

Python and Go extract archives with their standard libraries, which is why they ask for nothing more. On a slim image that lacks `unzip` or `tar`, either add those tools for TypeScript or pick Python or Go.

**What retention terms apply?** Managed Agents is not eligible for zero data retention (ZDR). The single exception is self-hosted Managed Agents under Legacy ZDR. A session is a stateful resource, and its transcript remains until you delete it, so running the worker on your own host does not make transcripts temporary.